`text_block` is the variable that holds Claude's reply in Anthropic's Python example of batch content moderation, where one Claude API call assesses many user messages and the prompt requests JSON only. It is the first block in `response.content` whose `type` is `"text"`, and `response` is the object returned by `client.messages.create`. Its `text` attribute is then loaded as JSON into `assessment`:

```python
text_block = next(block for block in response.content if block.type == "text")
assessment = json.loads(text_block.text)
```